**Who answers which question on the Google managed offering**

Two offerings bring Claude to Google Cloud: one Anthropic managed and one Google managed. With Claude Models on Google Cloud (Google managed), Google runs the service within Agent Platform, and several operational questions are therefore answered by Google Cloud.

*Which models can I call, where, and until when?* Google Cloud publishes the Claude models offered in each region, along with their retirement dates. The page is titled "Anthropic Claude models on Agent Platform" and lives at https://docs.cloud.google.com/gemini-enterprise-agent-platform/models/partner-models/claude. A team that wants to know how long its current model remains available, or whether a region it is considering offers that model, looks there. The Models API isn't supported on this offering.

*How much traffic can I send?* Rate limits and quotas are managed by Google Cloud. Its "Quotas for Anthropic Claude models" page gives the details, including how to request an increase.

*Who bills me?* The invoice comes from Google Cloud, and prices appear on its "Generative AI pricing" page. The endpoint type (global, multi-region or regional) also affects the price. The Usage and Cost API is unsupported here, as is the Admin API.

*Who governs my data?* Google Cloud governs data handling. One condition applies on top of that: Covered Models, a group that includes Claude Opus 5.6, require 30-day data retention unless you qualify to use them with zero data retention. Your account team can tell you whether you qualify.

Two of these answers meet when you choose where to send requests. The region determines which Claude models are on offer, and the endpoint type influences what you pay, so consult both the "Anthropic Claude models on Agent Platform" page and the pricing page for that decision.